**`verdict: { claude: comments, seats: 1 }` on protected files**

In a Claude Approvals rule whose `paths` name protected files (files that control how pull requests are reviewed), this verdict has two effects:

```yaml
verdict: { claude: comments, seats: 1 }
```

The `claude: comments` part makes Claude withhold its approval from every pull request that changes one of those files. The `seats: 1` part requires one person, and the pull request's author can meet it alone unless the rule excludes authors.